A crossword-clue generator built on Claude Opus 4.6 gives the model a fixed token allowance for reasoning and turns up the randomness to get playful wording. It runs through Claude Models on Google Cloud (Google managed), and its maintainer now wants Claude Opus 5.6.

Claude Opus 5.6 rejects both thinking budgets and sampling parameters, so those two settings have to go. The token allowance is a thinking budget; replace it with an effort level. Start at `medium`, then compare quality, cost, and latency on real clues. The randomness control is a sampling parameter; remove it.

Because the calls go through Claude Models on Google Cloud (Google managed), the generator must also use a global or multi-region endpoint. These steps are listed for code that starts on Claude Opus 4.6, 4.5, or 4.1.